# Comparison: how usable a Claude Cowork first draft was for three HubSpot leaders

Three HubSpot leaders, speaking in a Claude customer Q&A, each put a number on the first drafts they get from Claude Cowork. The figures are personal estimates, and each measures something slightly different.

**Daniel Jacobson, Director of Product Management, Developer Products**
- *Documents:* strategy memos and decision docs.
- *Input:* a short brief plus pointers, such as a Slack thread or a meeting transcript. He also wrote a memo-writer skill, a reusable setup that captures his voice and decision frameworks so that he does not re-prompt them each time.
- *Estimate:* the first output is usually 60 to 70% of the final shape, and the time from idea to reviewable draft fell from two hours to twenty minutes.
- *Remaining work:* he sharpens claims, cuts hedge language and adds the take that only he can write.

**Oscar Estrada, Senior AI Creative Technologist**
- *Input:* Slack messages, documents, Asana tasks and anything else that can be connected to Claude.
- *Method:* he finds it most helpful to have Claude list its assumptions and ask whatever questions it needs before it builds the doc.
- *Estimate:* for a document type that he creates repeatedly, he usually makes a skill, which gets him over 80% of the way there.

**Maggie Flinn, Lead Program Manager**
- *Documents:* executive decks, among others.
- *Input:* raw analysis from a tool rollout and a clear ask.
- *Estimate:* the structure and framing of the returned narrative arc, which comes with speaker notes, are usually 80 to 90% usable.
- *Remaining work:* she reworks what depends on her own context, such as whether the asks are realistic given resourcing constraints, and she iterates with follow-ups like "flag where I'm under-resourced."